**No token came back, or the token has expired**

An unfinished Claude turn cannot always be resumed directly. Some stops end with no token, and a token that did arrive eventually expires. Three ways forward remain. Resending an earlier resuming request works only until that request's token expires, and server tools can run again. Starting again means dropping the token and the turn's blocks. Asking Claude to continue means adding a `user` message after the complete blocks. These situations follow from the rules for resumption tokens, which have lifetime and size limits, in Resumable Messages (beta, header `resumption-2026-10-08`).